Marta maintains a small internal plugin for her data team and wants to teach Claude Code a new repeatable task, but she keeps jumping between writing files and rethinking the idea. She needs an order of work.

The skill-development skill in the plugin-dev plugin, kept in the GitHub repository anthropics/claude-plugins-official, sets one out under the name "Skill Creation Process." A skill here is a package made of a SKILL.md file and optional bundled resources. The process opens with four steps:

1. Understand the skill through concrete examples.
2. Plan the reusable contents.
3. Create the skill's structure.
4. Edit the skill.

The steps are meant to be taken in sequence. One may be skipped only when there is a clear reason it does not apply, so Marta should not drop planning just because she is eager to write.